Totals that come up short when pulling Claude spend by project tag can result from stopping after the first page. A single call yields at most 1000 rows, and `has_more` set to true means further pages remain to be fetched. This is how the beta Analytics API cost report (`GET /v1/organizations/analytics/cost`) behaves for Claude Enterprise organizations. Its figures are cents, sometimes fractional, with the discount already applied, and even complete totals may differ from the invoice.